**Q: We have a pile of Claude Code hooks and two worries: one of them is slow, and I've assumed that a `PreToolUse` hook that crashes stops the tool call. How do I check on both?**

For speed, look at your OpenTelemetry data. Claude Code 2.1.359 (January 5, 2027) added `hook_durations` to the `hook_execution_complete` event, which shows how long each hook took.

Your assumption about crashes needs correcting: a `PreToolUse` hook can end with an error and so not block the tool call. The same release added a warning in Claude Desktop and VS Code for exactly that case. When you see it, the hook failed and didn't block the call, so fix the error in the hook.